**If an attendee switches off a Zoom AI feature before the host arrives, the host is stuck with it off for that meeting, right?**

No, the host gets a choice. The Zoom Meeting SDK for Windows fires `onAICompanionFeatureTurnOffByParticipant(IAICompanionFeatureTurnOnAgainHandler* handler)` when a participant turned off an AI Companion feature before the host joined. As the partner-built Zoom plugin in Anthropic's knowledge-work-plugins repository shows, the handler offers `GetFeatureList()` and `GetAssetsDeletedFeatureList()`, each returning an `IList<AICompanionFeature>*`. The host then calls `TurnOnAgain()` to turn the features back on, or `AgreeTurnOff()` to keep them off.

```cpp
if (handler) {
    IList<AICompanionFeature>* features = handler->GetFeatureList();
    IList<AICompanionFeature>* deletedAssets =
        handler->GetAssetsDeletedFeatureList();

    handler->TurnOnAgain();
    // Or agree to keep them off
    // handler->AgreeTurnOff();
}
```